**The Default Workspace and Enterprise Frontier Safeguards**

The Default Workspace on Claude Platform can't take two settings that matter to a platform offering Enterprise Frontier Safeguards (EFS) to its customers. Anthropic refuses to turn on EFS there, and it refuses to turn off Anthropic Human Review there. The fix is to make those changes on a workspace other than the Default Workspace.